**Can I click `ask` on several files in Claude Code's diff panel and send all their diffs in one prompt?**

No, only one diff is attached at a time. In the diff panel (opened with `/diff` in fullscreen rendering, Claude Code v2.1.287 or later), the `Current` view shows your working tree, and each file has an `ask` button to the right of its name, above its diff. Clicking it adds that file's diff to your next prompt, and the button changes to `asked ✓` until you send the prompt. If you then click `ask` on a different file, its diff takes the place of the first one.